**Is "What If the Odds-Maker Built This" something Anthropic made itself? I saw it on claude.com and assumed it was a first-party tool.**

No, the maker is Lex from SigmaStudioz. "What If the Odds-Maker Built This" is a plugin listed in the Claude marketplace on claude.com, and its page credits Lex from SigmaStudioz both in the description and in the "Made by" line.

Anthropic's role appears in a different field of the listing, the developer tier, which for this plugin reads Verified. The marketplace explains that label this way: "Verified plugins come from developers whose identity Anthropic has verified." The tier is therefore a statement about who the developer is: Anthropic has confirmed the developer's identity, while the plugin itself is the work of Lex from SigmaStudioz.